Karim, a site reliability engineer, keeps a log of what happens in his local Claude Code sessions. Some sessions are connected to Remote Control and some are not, and he has been labeling the connected ones by hand afterward. He wants the logging script to do it.

Claude Code exposes this through an environment variable. In v2.1.199 and later, it sets `$CLAUDE_CODE_BRIDGE_SESSION_ID` to the Remote Control session ID while the local session has an active Remote Control connection. Hook handlers run with Claude Code's environment, so his command hook, a shell command run on a session event, can read it:

```bash
if [ -n "$CLAUDE_CODE_BRIDGE_SESSION_ID" ]; then
  echo "Remote Control session: $CLAUDE_CODE_BRIDGE_SESSION_ID" >> ~/sessions.log
fi
```

It differs from `$CLAUDE_CODE_REMOTE`, which is `"true"` in remote web environments and not set in the local CLI.